When an organization restricts where Claude Code plugin marketplaces may come from, a developer's attempt to add one from the company's self-hosted GitHub Enterprise Server instance (Team and Enterprise plans) can be blocked. The symptom is `/plugin marketplace add` failing with a policy error. An admin resolves it in managed settings by allowing that hostname with a `hostPattern` entry:

```json
{
  "strictKnownMarketplaces": [
    {
      "source": "hostPattern",
      "hostPattern": "^github\\.example\\.com$"
    }
  ]
}
```